**The resumption token for a `pause_turn` response**

A resumption token is what continues a paused turn when a Claude Messages API request enables Resumable Messages, a beta feature in which one turn can span several requests. After a `pause_turn` response, which signals that the server-tool loop reached its iteration limit, the application continues with that response's token. Leaving it out is risky: a continuation request that enables Resumable Messages and carries no token can return a 400 error.